**The three-pass requirement**

Three full passes over the eval set are required for the configuration that is kept when an eval hill-climb aims to cut latency in a Claude-powered app. The baseline used in the comparison needs three full passes as well. This is one of the noise rules that a latency delta has to clear, alongside interleaved configurations and a fixed measuring client and path.